Option C in `/ip-legal:takedown --respond`, the triage mode of the takedown skill in Anthropic's claude-for-legal ip-legal plugin, is engaging the sender of a DMCA takedown directly. It fits when there is room for a business resolution, such as a license, credit, or takedown of a narrower portion. The content stays down during the conversation. The next step is an outreach letter, and the skill warns against sending a counter-notice while discussions are live. It also says settlement-communication hygiene matters under FRE 408 or an equivalent, with protection coming from substance and context, not labeling.